**`anthropic.tools.computer`: anatomy of a Python desktop driver**

`anthropic.tools.computer` provides the beta class `BetaAbstractComputerToolset20260801` and its result types; input types come from `anthropic.types.beta`. Each tool method takes `context` and `input`. Below, `display` is your own desktop wrapper. `close()` calls `super().close()` first so that no call is using the desktop at shutdown.

```python
from anthropic.tools.computer import (
    BetaAbstractComputerToolset20260801,
    BetaComputerCursorPositionResult,
    BetaScreenshotResult,
    BetaToolsetCallContext,
)
from anthropic.types.beta import (
    BetaComputerCursorPositionInput,
    BetaComputerKeyInput,
    BetaComputerScreenshotInput,
    BetaComputerTypeInput,
)


class MyDesktop(BetaAbstractComputerToolset20260801):
    def __init__(self, display, **options):
        super().__init__(**options)
        self.display = display

    def screenshot(
        self, context: BetaToolsetCallContext, input: BetaComputerScreenshotInput
    ) -> BetaScreenshotResult:
        data = self.display.png_base64()
        return BetaScreenshotResult(data=data, media_type="image/png")

    def cursor_position(
        self, context: BetaToolsetCallContext, input: BetaComputerCursorPositionInput
    ) -> BetaComputerCursorPositionResult:
        x, y = self.display.cursor()
        return BetaComputerCursorPositionResult(x=x, y=y)

    def type(
        self, context: BetaToolsetCallContext, input: BetaComputerTypeInput
    ) -> None:
        self.display.type(input.text)

    def key(self, context: BetaToolsetCallContext, input: BetaComputerKeyInput) -> None:
        self.display.press(input.text, input.repeat or 1)

    def close(self) -> None:
        super().close()
        self.display.close()
```